A graphics programmer named Henrik is adding a settings menu to his firm's Windows meeting client. The menu offers four ways to draw video, and he wants to list them from most to least preferred.

For the Zoom Meeting SDK for Windows, the Zoom plugin's Custom UI architecture page gives this hierarchy of rendering backends: D3D11 FLIP > D3D11 > D3D9 > GDI. D3D stands for Direct3D, and GDI, at the bottom, is the software fallback. The backend is chosen through `InitParam.renderOpts.videoRenderMode`.

Henrik is also curious about what the top option does differently. The D3D11 FLIP model uses `DXGI_SWAP_EFFECT_FLIP_SEQUENTIAL`, which requires a dedicated child HWND (window handle). The page treats this requirement as further confirmation of the SDK's architecture, in which it creates child windows inside the app's parent window and renders there.